A quality lead is frustrated that an AI agent makes the same serious mistake on Monday that it made on Friday. She wants evidence that letting it recall earlier runs helps, and that it does not cost more.

Rakuten, a Claude Managed Agents customer, ran a pilot of agents with memory. These agents remember what went wrong in past sessions and avoid repeating it. Yusuke Kaji, General Manager of AI for Business at Rakuten, reported the results to Anthropic: initial critical errors dropped by 97%, and cost and latency were down more than 30%. He said there was no loss in output quality. His explanation was that agents adapt and steer clear of mistakes they have already seen. The numbers come from Rakuten's pilot.